# Design note: which `prefix_mismatch_behavior` value we send, and when

Our assistant calls the Claude Messages API with `claude-opus-5-5`, which has preserved thinking. A thinking block fails the API's prefix check when something before it has changed. The field `thinking.block_binding.prefix_mismatch_behavior` controls the outcome: `"error"` returns a 400, and `"drop_block"` drops the invalid blocks. Every request described here includes `anthropic-beta: thinking-binding-controls-2026-08-01`.

**Validating the test.** We trust a test only after seeing it fail. One session runs through our code, makes Claude think, and includes an intentional change. It uses `"drop_block"` so that we get the full list of invalid blocks and not just the first.

**Builds.** With the intentional change removed, real sessions run with this setting on all requests:

```json
{
  "thinking": {
    "type": "adaptive",
    "block_binding": {
      "prefix_mismatch_behavior": "error"
    }
  }
}
```

A change our code makes in those sessions stops the build with the 400. Plain turns don't touch the risky paths, so the suite has sessions that resume, compact, switch models, alter instructions and introduce tools late.

**Production.** The default remains `"error"`, which makes a failure surface as a 400 on every model. On receiving one, we switch that single conversation to `"drop_block"` for its remaining requests, persist the choice alongside it, resend once and log the error. Getting the identical error again tells us that the setting didn't arrive at the API.

**Returning to the default.** A conversation can leave `"drop_block"` once we delete the dropped blocks from its history while keeping the newer thinking. It then passes under `"error"`, as long as nothing else has changed.